Truncation length, the point at which a view of a large file gets cut off, became adjustable in the Claude API text editor tool on July 28, 2025. The control was an optional parameter called `max_characters`. It shipped in an updated tool version that also corrected some issues from the versions before it, and that version is identified as `text_editor_20250728`.